**A reservation function that receives the wrong types**

The booking function behind a restaurant's chat assistant expects a number of guests, yet its logs show occasional calls with a missing field or text where an integer belongs. The developer has been patching each case by hand.

Strict tool use in the Claude API holds a tool's inputs to its schema. It is switched on per tool with `strict: true`:

```json
{
  "name": "book_table",
  "description": "Call this when the user confirms a reservation",
  "strict": true,
  "input_schema": {
    "type": "object",
    "properties": {
      "guests": {"type": "integer", "description": "Number of diners"}
    },
    "required": ["guests"],
    "additionalProperties": false
  }
}
```

The schema must follow the structured-outputs rules, which is why the object sets `additionalProperties: false`. A ceiling applies on Claude Opus 5.6 and Claude Sonnet 5.6: a single request can include up to 256 strict tools. A booking assistant with a handful of functions stays far below that number.